**Q: Our exports mix minutes and hours for run time, and some don't label the unit at all. How does the claude-for-manufacturing consolidated dataset cope?**

It preserves the figures and flags the problem. `setup_hours` and `run_time_per_unit` are stored as the originating system states them and are never converted. The required `run_time_unit` column takes `min`, `h` or `undeclared`, read from the header or a unit column and never inferred from the size of the number. `time_unit_flag` is set in two cases: when a unit is undeclared, and when the `routings` and `operation_actuals` tabs use different units for the same part and operation. The flag names both units and computes no conversion.